An event-booking site written in TypeScript lets Claude look up the weather for outdoor venues. The developer has been writing if-statements to check each argument Claude sends, and he wants types and checks from one definition.

For the beta tool runner in the Anthropic TypeScript SDK, which executes tools when Claude calls them, the recommended approach is `betaZodTool()`. It gives type-safe definitions with Zod validation and requires Zod 3.25.0 or higher. He provides `name`, `description`, an `inputSchema` built with `z.object`, and an async `run` function:

```typescript
import { betaZodTool } from "@anthropic-ai/sdk/helpers/beta/zod";
import { z } from "zod";

const getWeatherTool = betaZodTool({
  name: "get_weather",
  description: "Get the current weather in a given location",
  inputSchema: z.object({
    location: z.string().describe("The city and state, e.g. San Francisco, CA"),
    unit: z.enum(["celsius", "fahrenheit"]).default("fahrenheit").describe("Temperature unit")
  }),
  run: async (input) => {
    return JSON.stringify({ temperature: "20°C", condition: "Sunny" });
  }
});
```

He confirms the project's Zod version meets that minimum before adopting the helper.